# Worked example: quiet streams through an older Claude apps gateway

A team runs a Claude apps gateway behind an ALB with the default idle timeout of 60 seconds. The gateway forwards to an upstream, its configured model provider, other than `provider: anthropic`. Streams that go quiet for a long stretch are being closed.

**Diagnosis.** The team finds that its image contains a release older than v2.1.229. On upstreams other than `provider: anthropic`, such gateways send nothing during quiet periods, so the load balancer sees an idle connection. From v2.1.229 on, the gateway writes a server-sent events (SSE) `ping` after about 15 seconds of silence on those upstreams. With `provider: anthropic` the mechanism differs, as the gateway passes along the Anthropic API's own pings.

**Options.** The team can update the gateway or raise the timeout. It chooses to update. The rule for the load balancer is an idle timeout longer than the gateway's keepalive interval, and 60 seconds exceeds 15, so the ALB default can stay.

**Rebuild.** The team builds its own image around the native `claude` binary. It picks `2.1.309` from the Claude Code changelog, and its image is arm64 and musl-based, so the build name is `linux-arm64` with `-musl` appended (an x64 image would start from `linux-x64`):

```
https://downloads.claude.ai/claude-code-releases/2.1.309/linux-arm64-musl/claude
```

The file is checked against the release's GPG-signed `manifest.json`, made executable with `chmod +x claude`, and copied into the build context. Because the team's build machines can't reach the release host, the release is mirrored into the internal registry, and the fleet is pinned to `2.1.309`.